Seeing what delegated agents are doing in Claude Managed Agents (beta) depends on how the work was handed out. When the agent passed a task to a worker on its roster, that worker has a separate event stream, called a session thread, and you can list the threads and stream one. When the agent started a large background job through dynamic workflows, progress is tracked phase by phase, and any thread belonging to that workflow run is open to read. On Amazon Bedrock only the `coordinator` type is available, and it cannot start runs.